# Worked example: following an async SessionStart hook in Claude Code

Dana, on Claude Code v2.1.295 or later, keeps an async command hook on `SessionStart` in `~/.claude/settings.json`. It has `"async": true`, so it runs in the background, and it returns project notes in the `additionalContext` field of its JSON response.

**Opening a new folder.** Dana starts an interactive session in a folder she hasn't trusted. Her hook doesn't run yet, even though it lives in her personal settings file. Claude Code holds back hooks from every settings file until she accepts the workspace trust dialog for this folder, or for a parent directory whose trust covers it.

**First delivery.** In a trusted folder, the hook runs and finishes while the session sits idle. Its response waits until Dana next interacts. Only an `asyncRewake` hook exiting with code 2 would wake the idle session at once.

**Resuming with unchanged notes.** `SessionStart` fires, and the script runs again. Its `additionalContext` and `systemMessage` text equals what Claude last received from this hook, so Claude Code skips the output. Had a synchronous `SessionStart` hook added other text in the meantime, the skip would not apply.

**Editing the notes.** The text now differs, so Claude Code delivers it.

**Running `/clear`.** The next time the hook runs, its text is delivered again even without changes. A compaction has the same effect.

A colleague on a version before v2.1.295 saw something else: Claude Code added the identical text to the conversation on every resume.